Noor, a platform engineer, already runs Claude Code inside a Linux virtual machine. The VM keeps sessions away from her real desktop, but she would also like tighter limits on the shell commands Claude runs within it. She assumed she had to pick one kind of protection.

Claude Code's isolation approaches can be layered. Running the built-in sandboxed Bash tool inside a container or VM adds OS-level command restrictions on top of the outer environment boundary. Inside her VM session she opens the sandbox panel and chooses a mode:

```
/sandbox
```

The VM then encloses the whole Claude Code process, including file tools, MCP servers, and hooks, while the inner sandbox restricts the filesystem and network access of Bash, PowerShell, and Monitor tool commands. Even with both layers, a session with network access can leak data Claude can read.